**Keeping a search string between 2 and 200 characters**

Two characters at the least and 200 at the most: those are the limits on the search string in the sample user search tool from the mcp-builder Node/TypeScript guide in the anthropics/skills repository (v1 of `@modelcontextprotocol/sdk`). Each limit has its own wording for failures, "Query must be at least 2 characters" and "Query must not exceed 200 characters". Both the limits and the messages are declared in the Zod validation schema, by chaining `.min()` and `.max()` onto `z.string()`.

```typescript
z.string().min(2, "Query must be at least 2 characters").max(200, "Query must not exceed 200 characters")
```